**Forum reply: can Claude Haiku 4.5 read my whiteboard photos and redraw them?**

It can do the first half. Claude Haiku 4.5 takes text and images as input, so photos of a whiteboard are acceptable material, but its output is text only. You can ask for a written transcription of the board; you will not get a picture back. On the synchronous Messages API, one response is capped at 64K tokens.

You also asked about attaching your meeting archive. The context window of Claude Haiku 4.5 is 200K tokens, which is roughly 150k words. Claude Haiku 5.5, the current Haiku model, has a 1M-token window and a 128K max output. Five times the tokens is not five times the words, though. On the current tokenizer, which arrived with Claude Opus 4.7, 1M tokens is roughly 555k words (2.5M Unicode characters), whereas models before that tokenizer fit about 750k words in the same 1M tokens.

About the tool names scribbled on your boards: two dates describe what Claude Haiku 4.5 knows. The training data cutoff is Jul 2025. The reliable knowledge cutoff, meaning the date through which its knowledge is most extensive and reliable, is earlier, at Feb 2025. If a board mentions something from May 2025, that falls after the reliable date, so explain it in your prompt. Claude Haiku 5.5 moves the reliable knowledge cutoff to Jun 2026.

If your app needs these limits at runtime, query them with the Models API, which reports limits and capabilities programmatically.